**`Dictation error: Couldn’t connect to the speech service`**

`Dictation error: Couldn’t connect to the speech service` is a message that voice dictation in the Claude Code VS Code extension can show on a network whose proxy inspects TLS traffic. Earlier versions show `Dictation error: WebSocket error:` instead. To confirm that the proxy's certificate is the cause, run **Claude Code: Show Logs** from the Command Palette, find the newest `WebSocket error` line, and check it for a certificate error such as `unable to get local issuer certificate`.